The `-o` flag (`--output`) of `evaluation.py` names a file for the evaluation report. The script is the MCP server evaluation harness in the mcp-builder skill of Anthropic's anthropics/skills repository. Without the flag, the report is printed to stdout; with it, the report is saved to the given file instead. This command writes the results to `evaluation_report.md`:

```bash
python scripts/evaluation.py \
  -t stdio \
  -c python \
  -a my_server.py \
  -o evaluation_report.md \
  evaluation.xml
```